A general counsel starts configuring an AI governance assistant and expects to be asked about regulations and red lines straight away. The first questions are about who will use it and which tools are hooked up, and she wonders whether her answers will lock any features.

They won't. In the cold-start interview of the ai-governance-legal plugin (part of Anthropic's claude-for-legal repository), these questions make up Part 0, titled "Who's using this, and what's connected." Part 0 comes before the AI governance specifics, and the skill says of its questions: "These shape how the plugin works, not what it can do." Her role, for example, sets the header on every output. Her practice setting decides how later questions about escalation and sign-off branch. The connector check shows which features will fall back to manual steps.